`onLiveTranscriptionStatus`, `onCaptionStatusChanged` and `onSpokenLanguageChanged` are change notifications on `IClosedCaptionControllerEvent` in the Zoom Meeting SDK for Windows. Per the partner-built Zoom plugin's captions guide, they are called, respectively, when live transcription status changes, when the caption enable status changes, and when the spoken language changes.

```cpp
virtual void onLiveTranscriptionStatus(
    ZOOMSDK::SDKLiveTranscriptionStatus status
) override;
virtual void onCaptionStatusChanged(bool bEnabled) override;
virtual void onSpokenLanguageChanged(
    ZOOMSDK::ILiveTranscriptionLanguage* spokenLanguage
) override;
```